**Which setting source loads which working-directory file**

When an Agent SDK session runs the `SessionStart` hooks in a working directory's `.claude/settings.local.json`, the source responsible is `"local"`. Loading `.claude/settings.json`, running its `SessionStart` hooks, and possibly starting the MCP servers listed in `.mcp.json` comes from `"project"`. Both are entries in the `settingSources` option, written `setting_sources` in Python. Because no trust dialog appears, including either one, or leaving the option unset, allows the directory's commands to run when the session starts.